**Matching a token's audience**

An identity provider may list several audiences in one JWT. Claude Platform's Workload Identity Federation accepts that form so long as a single element of the array is identical to the value that the federation rule expects. A near match does not pass, whether the token carries one audience or many. The two fields to compare after decoding the token are the JWT's `aud` claim and the rule's `audience` setting.